**`content[0]` is unreliable with the MCP connector**

`content[0]`, the first content block of a Messages API response, can't be assumed to hold text or a tool call when the beta MCP connector is in use. With `mcp-client-2026-09-15` or `mcp-client-2026-11-21`, the response may begin with `mcp_tool_listing` blocks, which record the tools returned by remote Model Context Protocol servers. Filter on `type`, as in this Python SDK snippet where `response` comes from `client.beta.messages.create`:

```python
results = [block for block in response.content if block.type == "mcp_tool_result"]
```